Nhung Ho, a Vice President of AI, is quoted on Anthropic's customer support solutions page praising Anthropic's support for its customers. Ho said that "Anthropic provides exceptional support, giving us direct access to expert researchers who help us get the most out of Claude." Ho also described the close partnership with Anthropic as instrumental in pushing output quality for the company's customers.